**I assumed I could copy the `data_residency` block from a workspace response and edit all three values with Update Workspace. Is that right?**

Only two of the three are listed as request parameters. The example response of the Claude API's Update Workspace endpoint (`POST /v1/organizations/workspaces/{workspace_id}`) shows this object:

```json
"data_residency": {
  "allowed_inference_geos": "unrestricted",
  "default_inference_geo": "global",
  "workspace_geo": "us"
}
```

The request's `data_residency` parameter lists `allowed_inference_geos`, which sets the permitted inference geos as `"unrestricted"` or an array of `"global"` and `"us"`, and `default_inference_geo`, the geo applied when requests omit the parameter. That default must be a member of `allowed_inference_geos` unless the latter is `"unrestricted"`. The third field, `workspace_geo`, shows up in the response with the value `"us"` but isn't among the update request's parameters.